**Setting a channel rule that takes priority over Claude's memory**

Sometimes a rule for one Slack channel needs to win over whatever Claude has been asked to remember there. Claude Tag has a place for that: open the channel's **Configure** page and write the rule in the **Channel instructions** field, which ranks above channel memory. Writing to it is open to channel members by default, though an admin can restrict it, and its scope stops at that one channel.